"It says redeemed, so why is there still a cache-write charge?" asks the developer of a museum audio-guide script writer. The app had retried a refused request on another Claude model, passing the token from the refusal, and expected the write charge to vanish completely.

This is how fallback credit, a Claude Platform beta enabled with `fallback-credit-2026-07-01`, is meant to work. When `usage.fallback_credit.status` is `redeemed`, the credit covers only the part that the first model read from its cache. Content that the refused request did not read from the cache is not credited, so a successful retry can still be billed for cache writes.

The developer's cost estimate should therefore be based on the first request's cache read and not on the whole prompt. A status of `not_applied` is a different case, in which `reason` names the failed check.